An internal tool at a logistics company lets staff pick any Claude model from a dropdown, and it has a switch labeled "answer without reasoning first." The developer maintains a hand-written list of the models that allow the switch, and she has to revisit it whenever a model is added.

On Claude Platform, thinking is configured per model, and only some models can run without it. One setting cannot be assumed to suit every entry in the dropdown. The Models API offers a way to check which models can run without thinking, so her tool can consult it in place of the manual list. The per-model thinking configuration and the method for making that check through the Models API are described here:

```
https://platform.claude.com/docs/en/build-with-claude/thinking.md
```

With that check in place, she shows the switch only for models that qualify.